**Blocking an agent or limiting built-in tools in Claude Code**

Two kinds of restriction became available on January 7, 2026, in Claude Code 2.1.0. To limit the built-in tools Claude can use in an interactive session, the `--tools` flag gained interactive mode support. To switch off one particular agent, a user could name it in settings.json permissions or with the `--disallowedTools` CLI flag, written in the form `Task(AgentName)`.

```
Task(AgentName)
```